**Q: I'm copying the end-to-end eval from the Claude Cookbook guide "Retrieval augmented generation". What does the judge send back that I need to parse?**

In that guide, published July 2, 2024, a judge model compares each generated answer with a reference called the "Correct Answer". The recorded run used Claude 3.5 Sonnet as the judge and Claude 3 Haiku to generate answers. The judge's reply is XML-style: an outer `<content>` element wraps its reasoning in `<explanation>` tags and a true/false verdict in `<is_correct>` tags.

```xml
<content>
<explanation>The Generated Answer is correct. ...</explanation>
<is_correct>true</is_correct>
</content>
```

Read the pass/fail result from `<is_correct>`, and look at `<explanation>` to see why the judge decided that way.